**Q: Could the daily-brief agent be talked into rewriting my preferences?**

No. In the daily-brief Managed Agents quickstart (anthropics/claude-quickstarts), your rules live in the `preferences` memory store, which the agent reads on every run. That store is mounted read-only at the filesystem level, so the agent cannot edit your rules. This matters because the agent reads Slack messages and pull requests written by other people, and any of that text can try to steer it. The README adds one warning for your side of the process: treat `proposals.md` as untrusted text when you review it.